**Column-level lineage in DataHub's Claude plugin: supported?**

Yes. DataHub's MCP server traces data lineage at two levels of detail: whole tables and individual columns. The plugin's page in the Claude marketplace lists two tools with lineage in their names, get_lineage and get_lineage_paths_between. An AI agent connected through the DataHub plugin is therefore not limited to table-level views when it needs to follow a single column.